**Planning a backfill from a quiet baseline**

A used bookstore marketplace has sent Claude a trickle of requests so far. Now it wants blurbs for its entire back catalog, and the developer's plan is to jump straight to the highest per-minute volume that the organization is allowed.

That plan accounts for only one constraint. Besides rate limits, which Anthropic manages, Claude Models on Google Cloud (Anthropic managed) is subject to ramp limits. A ramp limit caps how fast the Anthropic organization's token usage on a model can grow. Staying within the rate limits shown at `platform.claude.com/spending/rate-limits` doesn't by itself settle whether a sharp jump is allowed.

Because the ramp limit concerns the pace of growth, the developer should schedule the catalog job so that token usage on the chosen model rises in steps.